**List Code Artifacts: method and URL**

List Code Artifacts is an endpoint of Anthropic's Compliance API, part of the Claude API. It returns the Artifacts owned by organizations under the parent organization. The call is a GET request to `https://api.anthropic.com/v1/compliance/apps/code/artifacts`. In its basic form it carries headers only, with no query string and no request body. Every query parameter (`limit`, `page`, `organization_ids[]`, `user_ids[]` and the `updated_at` filters) is optional, and when `limit` is omitted a page holds at most 20 results.